A help desk vendor runs three apps on the Claude Messages API and stores only the reply text from each call. When a record arrives saying an Anthropic reviewer viewed a message, the developer cannot tell which app, user or ticket thread it came from.

The fix goes into her own logging. Access Transparency reports human views as `anthropic_access` events on the Compliance API Activity Feed, and each event's `resource_details.id` holds the message ID (`msg_...`) of the viewed request. Every Messages API response body carries that ID in its `id` field.

She should save the response `id` beside internal metadata such as application, end user and conversation. When an event arrives, she joins on it. With her own example tables:

```sql
SELECT r.application, r.end_user, r.conversation
FROM access_events e
JOIN request_log r ON r.message_id = e.resource_details_id;
```